Be sure before you stop an agent's background script on self-hosted Claude Managed Agents, since a dynamic workflow run (beta) has no resume once ended. You need IDs first, so list the open runs with `cma-server sched -config /etc/cma-server/config.yaml runs` and note the session ID and run ID. Then issue the same command again, swapping `runs` for one of these:

```
end-run <session-id> <run-id>
end-run <session-id> --all
```

The first line targets a single run. The second takes down every run in that session.